**Can the Claude desktop app ping me every time a project thread finishes a turn? Also, how do I mute one noisy project?**

Both are in the same place: choose **Notifications** in that project's sidebar menu. There you can add a notification for each time a thread finishes a turn, or turn notifications off for that project.

A thread is the session Claude starts for a task in a Claude Code project (public beta on Pro, Max, Ultra, Team, and Enterprise plans). Finished turns aren't among the defaults. Out of the box, the desktop app notifies you when Claude posts in the project conversation, when a thread hits an error, and when a thread needs your input. No notification appears while you're viewing the project.